Permission policies apply to every kind of tool a Claude Managed Agents agent can call: built-in tools, MCP tools and custom tools. They are settings that control what happens to each call. There are three possible treatments. The call can be allowed, it can wait until you give approval, or it can be checked by the server.